**Q: Why might Claude Cowork feel great at first and then underwhelming a month later?**

HubSpot's Daniel Jacobson, Director of Product Management for Developer Products, named this as a pitfall of letting Claude Cowork stay generic: "Week one feels magical, week five feels disappointing if you didn't invest in scaffolding." The scaffolding in question is information scaffolding, and Jacobson's third piece of advice for new teams was to treat personal and team knowledge bases as architecture. In Jacobson's view, improvements to information scaffolding often compound as much as, or more than, model improvements. Jacobson said that skills (reusable setups for repeatable tasks), connectors (integrations with other tools) and structured memory together turn Cowork from a chatbot into a thinking partner.